**Self-check quiz: Compliance API local sessions**

Setting: a Claude Enterprise organization reads local sessions (Claude conversations that run on users' machines) from `GET /v1/compliance/apps/sessions/local`.

**1. A developer works in Claude Code, clears the context, and keeps going. How many session records result?**
Two. A record corresponds to one client session ID, and both clearing context and opening a new conversation start a new record. Claude Science has a similar expected split: a conversation that continues across some app updates appears as two sessions.

**2. Capture starts for the organization at 12:00. Session A ran 09:00–10:00. Session B began at 11:30, and its first captured call was at 12:04. What is listed?**
Only B, since the list requires at least one captured call. B's `created_at` is 12:04, not 11:30.

**3. True or false: every message in session B will have readable content.**
False. Messages in a listed session can be marked unavailable, for instance when Anthropic's data-handling policies withhold them.

**4. The list shows one `updated_at` for a busy session, and fetching it by ID shows a later one. Which is exact?**
The fetched one. On the list endpoint `updated_at` is a lower bound, which can momentarily lag for a session still active at a page boundary or at the upper end of a `created_at` window. Retrieving the session or its messages always reflects the exact latest retained call.

**5. An administrator sets a custom retention period for projects only. Does local session retention change?**
No. Periods for projects or artifacts have no effect here. A period set for chats or for all data does apply, and it is configured on the Data and privacy page under **Organization settings** in claude.ai.